**Q: I'm brand new to the Claude Agent SDK. If I use `/new-sdk-app`, will it point me to docs or explain the basics, or will I just be left with a folder of code?**

You should get both docs and explanations. The `/new-sdk-app` command in the Agent SDK Development Plugin (`agent-sdk-dev`, from the `anthropics/claude-plugins-official` repository) has Claude provide a getting-started guide once setup is complete and verified. Among its useful resources, the guide links to the SDK references:

- TypeScript: https://docs.claude.com/en/api/agent-sdk/typescript
- Python: https://docs.claude.com/en/api/agent-sdk/python

Claude is also told to explain four key concepts in that guide: system prompts, permissions, tools and MCP servers.